The GIS Cloud MCP server is the connection through which Claude works inside GIS Cloud, a cloud GIS (geographic information system) platform listed in the Claude marketplace. With it, Claude can create maps and layers and style them. It can add features, edit them and query them. The server also lets Claude run spatial analysis and structured SQL over the user's data, and render live interactive maps.